A self-hosted Agent Proxy is a proxy that you run inside your own network, placed between the Claude Code sessions of your self-hosted environment and the services those sessions call. Its job is to let sessions on your self-hosted runners use the Claude Tag bundles on claude.ai that apply to them. A bundle is a named set of access, for example connectors and allowed domains, which you create in Claude Tag. The proxy is in public beta and needs Claude Tag set up.